**Field map for a Managed Agents `event_delta`, please.**

An `event_delta` is the preview event that carries one piece of an `agent.message` in Claude Managed Agents (event deltas are in beta):

```json
{
  "type": "event_delta",
  "event_id": "sevt_01abc...",
  "delta": {
    "type": "content_delta",
    "index": 0,
    "content": {
      "type": "text",
      "text": "Here is the summary"
    }
  }
}
```

The top-level `event_id` names the event that is being extended. Inside `delta`, `type` is `content_delta`, and `index` says which content block of the message the fragment belongs to. The new text itself sits at `delta.content.text`, with `delta.content.type` equal to `text`. To build a preview, append that text to an entry keyed by `event_id` and `delta.index`.